**Q: Calling Claude's agents, tunnels and memory store endpoints over plain HTTP. Which beta value goes with which path?**

These Claude beta APIs are tied to particular endpoints, and each needs its own value in the `anthropic-beta` header on every request:

| Path | Beta name |
| --- | --- |
| `/v1/agents`, `/v1/sessions`, `/v1/environments` (Claude Managed Agents) | `managed-agents-2026-04-01` |
| `/v1/tunnels` (MCP tunnels) | `mcp-tunnels-2026-06-22` |
| `/v1/memory_stores` and its sub-resources | `agent-memory-2026-07-22` |

A request to `/v1/sessions`, for example, carries `anthropic-beta: managed-agents-2026-04-01`. Sending the header once isn't enough, as each call must include it. One platform exception applies: Claude Managed Agents for Amazon Bedrock expects `managed-agents-2026-04-01` on memory store endpoints.